Building a coding assistant or an agent on Claude Opus 4.8 raises the question of how much token spend to allow for intelligence. For most such workloads the best answer is to set the effort parameter to `xhigh`, so begin there. For most other work where the intelligence of the result matters, go no lower than `high`, the effort level that strikes a balance between tokens used and capability.